**Q: Something started listening on port 4010 when I ran the tests in anthropic-sdk-typescript. What is it, and can I start it myself?**

That is the mock API server. According to the repository's `CLAUDE.md` contributor guide, where `./scripts/mock` exists, `./scripts/test` starts a mock server on port 4010. It skips that step in two cases: a server is already up, or `TEST_API_BASE_URL` is set. The mock server needs Node.

To run it on its own, call `./scripts/mock`. It serves `scripts/mock-spec.json.gz` unless you pass a spec path or a URL, and the `--daemon` flag runs it in the background:

```sh
./scripts/mock --daemon
```